**Handoff note: what our eval measures besides answer quality**

You are taking over the eval for our recipe-substitution assistant, which runs on the Claude API. We built it with `/claude-api build-eval`, so it has the usual three parts: input cases, a runner that sends each case through the app, and a grader.

Quality is only one thing the runner captures. It can also log *side-channel metrics*, which are per-case measurements that sit next to the grade. When we set up grading, the menu included how long the output was (in words or tokens), how many tool calls the app made, what the case cost and how long it took.

We started from the product's fixed limits. The setup asks whether the flow has a hard ceiling, and gives "must answer in under 10 s" as the kind of rule it means. Ours does: people use the assistant mid-recipe, and the product team set a maximum wait. That made latency a required pick. We added output length because the answer has to fit a phone screen, and tool-call count because the assistant looks up ingredients. We skipped cost.

Our picks are saved as `perf_fields` in `_state.json`. You will see them as columns in two places:

- the report's full viewer, where you read results case by case
- hillclimb's status table, which you use when improving the app over several rounds against this eval

A metric that we did not pick has no column in either place, which is why cost is absent. The selection governs what is displayed and nothing more. If the product team changes a limit or adds one, revisit the list with that ceiling in mind.